A platform engineer at a furniture manufacturer wants colleagues to ask Claude about production schedules held in an in-house system, following the planning team's routine. The tool is useless to anyone outside the company, so she has no interest in a public listing.

She still builds a Claude plugin and makes the same choices as a public developer:

- An MCP connector, pointing at a remote MCP server she hosts, if Claude must read from or act in the system
- Skills for the sequence of steps, the defaults, and what good output looks like
- Optional commands, agents, and interactive UI

Distribution is what changes. When building for one's own organization without listing publicly, the result goes out as a custom connector and an organization plugin instead of through the directory. Her server reaches colleagues as the custom connector, and the package as the organization plugin.